An executive sponsor who introduced the product and championed it inside the customer's company announced three weeks ago that they are leaving, and that news sits in the interaction history. The headline numbers look excellent: 40% quarter-over-quarter usage growth, no support tickets, a happy December quarterly business review, and renewal 30 days away. This mock account, which tests the judgment of the Account Intelligence Agent in Anthropic's `anthropics/agent-sdk-workshop`, is Pelledryn Data Sciences, ID A-2201.